**What's the first thing Claude is told to do when it starts coding under the algorithmic-art skill?**

Claude is told to read the template. Step 0 of the p5.js implementation in Anthropic's algorithmic-art skill (anthropics/skills on GitHub) says that before writing any HTML, Claude should read `templates/viewer.html` using the Read tool. It should then study the file's exact structure, styling and Anthropic branding.

The skill is specific about how the file is used: it is the "LITERAL STARTING POINT," not just inspiration. The interactive viewer for the artwork is therefore built from that file. The skill marks this step as critical and sums it up as "The template is the foundation. Build on it, don't rebuild it."